Priya, a backend developer, told Claude Code an hour ago to keep working until a payment module was migrated to a new API. Her team lead has now cancelled the migration, and Claude is still starting new turns without being asked.

What keeps Claude going is a goal set with the `/goal` command, a completion condition that Claude Code checks after every turn. To remove an active goal before it resolves, Priya runs:

```text
/goal clear
```

Claude confirms by printing `Goal cleared:` followed by the condition, so she can see exactly which goal was removed. If no goal was active in the session, Claude prints `No goal set` instead. The same `/goal` command sets, checks and clears a goal, and the argument decides which action happens.